# Shadow versus enforcing: two live states of Inference hooks

Claude Enterprise organizations can use Inference hooks to hold prompts, tool calls and, in beta, uploaded files until their own AI security server returns an allow or deny verdict. While **Enforce verdicts** is off, that server is never contacted. Once it is on, the **Mode** setting under **Failure handling** decides whether a deny has any effect.

| | Shadow | Enforcing |
| --- | --- | --- |
| **Enforce verdicts** | On | On |
| **Mode** | **Shadow mode** | **Allow the request** or **Block the request** |
| The server receives | What you chose to check | What you chose to check |
| A deny | Blocks nothing | Blocks the request |
| Tool call frames | Sent with **Validate tool calls** on; no call is blocked | Sent with **Validate tool calls** on; calls wait for the verdict |

The first row is easy to overlook. Selecting **Shadow mode** alone produces no verdicts, because **Enforce verdicts** is the switch that sends prompts to the server. The settings page confirms the state with the badge **Shadow mode — not blocking**.

Since the server sees the same traffic and answers the same way in both states, shadow mode is where an organization tunes its policy against real use before enforcing it. A request goes on to the model after a deny, and also when the server can't be reached. One exception exists: with **Check files** on, a few files are refused even in shadow mode.

Moving from the left column to the right takes one change. Set **Mode** to **Allow the request** or **Block the request**, and verdicts are enforced again, provided enforcement is on.